A business school lecturer is preparing a class on how much of an analyst's routine might be automated, and she wants a vendor's own forecast to discuss. Hebbia, which builds on Claude, stated a vision of a fully autonomous AI knowledge worker in Anthropic's case study. Product Manager Divya Mehta predicted at the time: "In three months, users will simply drop a folder into Hebbia, and it will orchestrate the analysis, split the document by categories, run all the matrices, and create the final report." Matrices refers to Hebbia's Matrix, which analyzes hundreds of documents simultaneously. Over five years, Hebbia expected AI to evolve to true autonomy, working alongside humans as a partner in knowledge work. Both timelines were Hebbia's forecasts, counted from the time of the case study, and the lecturer should present them as predictions.